**We ship on Mac, Watch and Vision as well as iPhone. Is the Swift package for calling Claude from Apple's Foundation Models framework limited to iOS, and is it a finished release?**

It is not limited to iOS. As announced in the claude.com changelog on June 9, 2026, the package works on five Apple operating systems: iOS 27, iPadOS 27, macOS 27, visionOS 27, and watchOS 27. All four of your platforms are on that list, each at version 27. On the second question, the package was announced as a beta, and the changelog entry carries the Beta label.